**From a dice-rolling tool to a clickable dice view**

About 50 extra lines in `server.mjs`, with no build tooling, are enough to give an MCP tool a small interactive view for Claude. The example is `roll_dice`, the tool written in the "Build your first MCP server for Claude" tutorial. After the edits, the tool has a UI that pictures every die rolled and carries a button labeled **Roll again**. The tutorial that walks through this change is the MCP Apps quickstart, titled "Add an interactive UI to your MCP server", and it assumes the earlier server already exists locally.